**Why a Bedrock deployment may need a base URL and an explicit model list**

A token-validating proxy receives the user's token when a third-party (3P) Claude Desktop deployment on Bedrock uses identity-provider sign-in. Because of that proxy, the configuration cannot omit `inferenceBedrockBaseUrl`. No model discovery takes place either, which means an administrator has to name the models in `inferenceModels`. Both rules belong to the OpenID Connect credential kind introduced on 2026-09-22 in v2.7032.0, written as `inferenceCredentialKind: "external-idp"`.